To jump from one of Claude's replies straight to an issue it mentioned, click the reference itself. This works in a Claude Code interactive session when two things hold: Claude wrote the reference with an owner, a repository and a number, as in `owner/repo#123`, and your terminal can display hyperlinks. Claude Code calls these clickable mentions issue reference links. A few cases are excluded, such as references inside code blocks.